**Options of the TypeScript `AnthropicBedrock` constructor**

`awsAccessKey`, `awsSecretKey`, `awsSessionToken` and `awsRegion` are the options that `new AnthropicBedrock()` takes in TypeScript to reach Claude on Amazon Bedrock's `bedrock-runtime` endpoint. Use `awsSessionToken` with temporary credentials, or omit the keys and rely on default AWS credential providers such as `~/.aws/credentials`. Models numbered 4.6 or lower, Claude Opus 4.6 among them, don't support API version `2026-10-21` on Bedrock, which the latest SDK sends by default. Install for them with `npm install @anthropic-ai/bedrock-sdk@0`.

```typescript
import AnthropicBedrock from "@anthropic-ai/bedrock-sdk";

const client = new AnthropicBedrock({
  awsAccessKey: "<access key>",
  awsSecretKey: "<secret key>",
  awsSessionToken: "<session_token>",
  awsRegion: "us-west-2"
});

const message = await client.messages.create({
  model: "global.anthropic.claude-opus-4-6-v1",
  max_tokens: 256,
  messages: [{ role: "user", content: "Hello, world" }]
});
console.log(message);
```